Before a long hiking sabbatical, a copywriter named Ines decides to end her Claude Max subscription and sign up again in spring. She has a couple of unused limit resets and has been hoarding them, thinking they will be handy when client work returns.

Saving them across a cancellation is a gamble. Anyone cancelling a Claude Pro, Max, or Ultra subscription should use unused limit resets before the plan ends, because Anthropic can't guarantee they'll be available if the person resubscribes. Ines does have a window: her cancellation takes effect at the end of the current billing period, and Max remains usable until then. She can cancel now, at least 24 hours before her next billing date to avoid another charge, and use the resets while finishing her final projects.